Cryptographic signing is one of the supply chain controls in Anthropic's "Zero Trust for AI Agents" guide. The recommendation is to sign models and software at every stage through production deployment. The guide warns that signatures verified only at deployment might not catch subsequent tampering, so it also calls for runtime verification, which confirms the ongoing integrity of the signed components.